**Can Claude Code drop the planning conversation once I approve a plan?**

*Question:* My plan mode sessions in Claude Code chew through a lot of context before any code gets written. Is there a way to start implementing with a clean slate but keep the plan?

*Answer:* Yes. Turn on `showClearContextOnPlanAccept`. Claude Code then puts a new option, **Yes, clear context and …**, at the top of the approval menu that appears when Claude finishes a plan in plan mode. Picking it approves the plan, wipes the conversation context, and begins implementation from the plan alone. The key is a Boolean that defaults to `false`, and it works in user, project, local, or managed settings.

```json
{
  "showClearContextOnPlanAccept": true
}
```